**Must every helper be set up in advance?**

A knitting-pattern marketplace wants patterns checked for stitch counts, yarn yardage and unclear abbreviations. The developer has started configuring one agent for each check and wonders how many more will be needed for cases nobody has thought of yet.

With dynamic workflows in Claude Managed Agents (beta), advance setup is only one option. The session's agent writes a workflow, a program that runs many agents, and that program can define inline agents itself. The alternative is a predefined agent, which the developer lists in the `predefined_agents` list of `workflows` (`predefinedAgents` in Java and PHP; `PredefinedAgents` of `Workflows` in C# and Go).

The two kinds run the same way: each agent works in its own session thread, on a prompt that the program wrote. The marketplace can list the stitch-count checker it already has and leave the abbreviation check to an inline agent.